Before her design studio adopts a new add-on for Claude, office administrator Helen likes to write down exactly which operations it exposes, so that colleagues know what they are getting. She is looking at the one that links Claude to 1,000+ apps.

That add-on is the IFTTT integration, and its page in the Claude marketplace (claude.com/marketplace/plugins/ifttt) lists 14 tools:

```
get_user_info
get_services
search_services
get_triggers
get_actions
get_queries
run_action
run_query
search_applets
get_applet
create_applet
enable_applet
connect_service
geocode
```

Helen can copy this list into her notes as the set of tools the listing names. The names refer to user info, services, triggers, actions, queries, Applets (IFTTT's automations) and geocoding.